Each morning, a frontend contractor named Isabel opened her laptop lid and found that all three of her Claude Code windows wanted her to log in again at the same moment. She had left them running overnight while the laptop slept.

The symptom matches a problem in Claude Code versions before v2.1.211. In those versions, waking the machine from sleep could cause two sessions to renew with the same token. That revoked the saved login, which sessions on one machine share, and prompted every open session to log in again at once.

Isabel can check which version she has:

```bash
claude --version
```

A number below 2.1.211 means her install predates the version where this behavior ended. Running `/login` re-authenticates her in the meantime.